**Filling in model dates on a yearly roadmap**

Roadmap planning for a Claude-based product calls for two values per model: where it stands in its lifecycle, and what retirement commitment applies. For Claude Opus 5.5 those are active but legacy, with retirement no sooner than September 22, 2027. Collecting the same pair for any other Claude model takes a single visit, because both are published together for all models at https://platform.claude.com/docs/en/about-claude/model-deprecations, under the title Model deprecations.